**A reply that follows the old instructions' reasoning**

A tutoring app switches its system prompt from beginner mode to advanced mode and resends the earlier thinking to Claude Haiku 5.5. No error comes back. The old thinking blocks, written about the beginner prompt, were passed to the model and charged as input even though they failed the prefix check. The request could instead have been rejected, so the app needs handling for each outcome. With `prefix_mismatch_behavior` (beta) unset, Claude Haiku 5.5, Sonnet 5.5, Opus 5.5, and Fable 5.1 behave this way and are marked "Possible 400 error."